Token use adds up in a Claude Managed Agents dynamic workflow because each of the many agents in a workflow run consumes tokens. To put a ceiling on the session's spend, with those background runs counted, set a session budget. Its amount is given in cents: a $5 cap is written as "500". Dynamic workflows are part of the multiagent orchestration beta.